The pre-submission check for the Claude plugin directory has three steps. First, and optionally, run Claude Code's `claude plugin validate` command on your machine to catch syntax and schema errors before you push:

```bash
claude plugin validate ./your-plugin
```

Second, select **Validate** in the developer portal at claude.ai/directory/manage, which runs every directory check. Third, read the report, fix every finding that it marks **Blocking**, and then submit the plugin.